The Bash tool in Claude Code became stricter about two commands in version 2.1.290. `pyright` stopped being treated as a read-only command, so the tool now asks for permission before running it. Bash permission checks also changed for `ps`: more forms of that command now ask for approval, where previously those forms ran without asking.